A transcript with timestamps or speakers, one in the srt or vtt subtitle format, or one produced with "translate to Spanish" can be obtained from a video or audio file using VideoDB, a plugin in the Claude marketplace. The command for this is `/transcript`, and the plugin's listing gives its usage as follows:

```
/videodb:transcript <YouTube link, URL or m- id> [timestamps | speakers | srt | vtt | "translate to Spanish"]
```